Background jobs in Code sessions are a way for an MCP tool to run without holding Claude's turn open. In Claude Desktop on 3P 19.28495.1 or later, a tool of a remote MCP server that Claude Desktop connects can run as such a job in a Code session. Claude ends its turn, and when the job ends, Claude starts a new turn by itself.